**I assumed a good Claude workflow was basically one huge, detailed prompt that handles the whole job. Is that the idea?**

No, the idea points the opposite way. A workflow is a predefined series of calls to Claude, and the key to designing one is taking a big task and breaking it down into much smaller, more specific subtasks.

Take "turn these customer reviews into a report." You might split it into one call that groups the reviews by topic, another that summarizes each group, and a last one that assembles the summaries into the report. Each call has a narrow job. That decomposition lets Claude focus on one subtask at a time, which generally leads to higher accuracy, and it leaves you with exact steps that are far easier to evaluate and test.